Following a colleague's setup checklist, a developer building a museum audio-guide script generator reaches a step that says to confirm the storage location field in the Claude Console. The field isn't on his screen. His team uses Claude Models on Google Cloud (Anthropic managed), and he suspects a missing permission.

The absence is expected on that platform. The field in question is **Workspace geo**, which reflects where data is stored at rest and where endpoint processing, such as image transcoding and code execution, happens. On Claude Models on Google Cloud (Anthropic managed), workspace geo is not configurable, and the Claude Console doesn't display the **Workspace geo** field at all. Every workspace on that platform uses `"us"` as its workspace geo, so he can skip the step and record `"us"` as the value.